**Q: New user here. Claude Desktop is showing me two folder paths and two buttons. Which path is which?**

That prompt means a folder connected to your Claude cloud session was renamed or moved, and Claude Desktop on your Mac (macOS 14 or later) found it again. The first path is the folder's new location, and the second is its old location.

Read both paths before you respond. Your choices are **Keep connected**, which lets the session work with the folder at the new location, and **Not now**, which leaves the session without it until you connect it again. If the change wasn't made by you or at your request, pick **Not now**.